**I'm reading a `differentiation.json` for a science lesson. I assume the standard fields hold the Performance Expectation word for word, not a paraphrase. Is that right?**

Yes. The science mapping of the `k12-lesson-differentiation` skill, in Anthropic's anthropics/k12-teacher-skills repository on GitHub, specifies that `shared.standard_code` and `shared.standard_text` in `differentiation.json` hold the Performance Expectation verbatim. The Performance Expectation (PE) is the science standard that the lesson addresses, and it goes into these two fields without rewording or shortening. The same mapping fixes the subject field: `shared.subject` is set to the string `"Science"`.